Cost per solved task, rather than cost per token, gives the fair reading of a Claude upgrade, because identical text uses about 30% more tokens on Claude 4.7 and later models. By that measure most within-family upgrades on Anthropic's coding benchmarks came out cheaper, and none solved fewer tasks. There were exceptions on cost: on SWE-bench Pro problems, Claude Opus 5 solved more than Claude Opus 4.8 and also cost more for each task it solved.